"Why is there a quoted `125` in here?" asks a new hire reading the code of a used-car listing generator. The product spec says each listing may cost at most $1.25 of agent work, and he is tempted to tidy the value into the number `1.25`.

The quoted form is what Claude Managed Agents (beta) asks for. A session's `budget` sets a ceiling on list cost through `max_list_cost`, and the `amount` there is a whole number of US cents written as a string. That makes $1.25 USD `"125"`:

```python
budget = {
    "type": "limit",
    "max_list_cost": {"amount": "125", "currency": "USD"},
}
```

The API takes a string instead of a number so that floating-point rounding is never applied to the amount. His edit would get both the unit and the type wrong. This Python dictionary is passed as `budget` when the session is created.